An auction house wired Claude to its lot-cataloging system, and the installation finished cleanly. Days later, a fix for failing calls pointed to a mistyped address from day one, and the engineer wonders how the typo got past the installer.

The link is an MCP tunnel in Claude Enterprise. Its setup component saves the tunnel domain and the tunnel ID the first time it runs, and it has no way to check the domain. A wrong stored value therefore has its own correction procedure, and the steps go in order: edit the wrong value without deploying it, get credentials for the correct tunnel where they are needed, deploy the correct value, then test the tunnel with a tool call. On a research preview tunnel in claude.ai, the procedure applies only from release 3.0.0.